When a plugin you built with **Create with Claude** is no longer wanted, you can either switch it off or take it off your account. Both actions begin by opening the plugin from `claude.ai/customize/plugins/yours`. The labels vary, so use what you see. Taking it off the account is done from the plugin's menu, where the entry reads either **Delete** or **Remove**. Switching it off is done with a toggle on the page or a menu entry named **Disable**.